A skill installed from Claude's directory shows up in Customize > Skills and is enabled by default. Because it starts out switched on, Claude can use it automatically when it is relevant. The user can toggle the skill off at any time. Toggling it off doesn't take it out of the directory, so the user can re-enable it later.